An Elixir developer at a sailing-school booking site has a fresh AWS account and plans to call an agent with raw HTTP requests. Her open questions are how to prepare the account, what each role may do, and where the endpoints are described.

For Claude Managed Agents on Amazon Bedrock (beta), AWS's guide to Claude Managed Agents is the place with the integration details:

```
https://docs.aws.amazon.com/bedrock/latest/userguide/claude-managed-agents-bedrock.html
```

She follows it before writing code, to set up the AWS account, the IAM roles and the sandbox where the agent's built-in tools run. It lists the permissions for two roles that differ: the one that signs her requests and the one a session runs as. It also links to the REST API reference, which is what a developer uses to call Claude Managed Agents without an SDK.